Run events in Claude Managed Agents (beta) arrive on the session's event stream, which is the place to monitor a workflow run, meaning one execution of an agent-written program that runs many agents. As the run starts, `workflow_run.created` shows its name, description, and phases. A phase is a named stage of the run, such as "Read the contracts." Phase events then let you follow the run's progress through those stages.